A friend told a dog groomer that every page on her website has to reach a certain length before search engines take it seriously. Her nail-trimming page is four sentences long, and she wants a number to aim for.

The audit checklist in the seo-ai-visibility skill, part of Anthropic's Small Business plugin, doesn't give one. Word count is among its per-page checks, but the pass condition is that the page has enough words to answer the question. The checklist sets no target number, and its reason is that "thin is a symptom, not the disease."

So the test for the groomer's page is whether a customer gets the answer. The checklist's content checks point at what that involves: facts such as price range, service area, hours and what is included, stated plainly. Length alone neither passes nor fails the page.